Infrastructure gets deployed before any full backend code exists when the agent in Anthropic's archived riv2025-long-horizon-coding-agent-demo repository builds an app. After laying down a monorepo, shared Zod schemas and a `tests.json` file as Phase 1, the agent produces a CDK stack with Lambda handlers that are only stubs. Committing and pushing these sets off the `deploy-infrastructure.yml` workflow. That second step is Phase 2a, and the repository's ONBOARDING.md labels the whole sequence the "CDK-first" phase flow.